If a JWT's `sub` claim fails a federation rule's `subject_prefix`, Anthropic denies the Workload Identity Federation exchange and the Claude Console's authentication history labels the attempt `match_subject_prefix`. A different mistake, sending no workspace to a rule that spans several workspaces, is labeled `workspace_id_required` in that history. The caller sees the same `401` `authentication_error` in both cases, so these recorded labels are what tell you whether to examine the subject claim or to supply a workspace ID.